**Q: One Zoom Events co-editor scope in my notes ends in "coeditor" and the other in "coeditors". That mismatch is how they're really listed, isn't it, and not my typo?**

Your notes match the listing. The classic OAuth scopes reference in the Zoom plugin for Claude (anthropics/knowledge-work-plugins), based on Zoom's developer docs, spells the write scope in the singular and the read scope in the plural:

```
zoom_events_coeditor:write
zoom_events_coeditor:write:admin
zoom_events_coeditors:read
zoom_events_coeditors:read:admin
```

The singular write scope and its `:admin` variant cover one API, Add or remove event co-editors. The plural read scope and its `:admin` variant cover List coeditors.